Up to 4,096 characters of guidance can accompany a memory store when it is attached to a Claude Managed Agents session. A memory store (public beta) keeps text files across sessions and already has a `name` and `description`, which belong to the store itself. Guidance that applies to a single session, such as telling the agent to check the store before starting any task, is added on top of those. It goes in the optional `instructions` field of the `memory_store` resource in the session's `resources[]` array.